**I'm curious about the backstory. What was going on for Nate Parrott at Anthropic that pushed him to start the project that became Claude Design?**

By his own account, he was falling behind his engineers. During the fall of 2025, Parrott was the sole product designer on Claude Code for VS Code. He and two engineers were rethinking everything Claude Code does so it could work in a friendly interface outside the terminal, and they shipped the beta at the end of September. Opus 4.5 arrived that November, and the Claude Code team began shipping quickly and aggressively. The engineers' output climbed far above what it had been, while Parrott kept delivering at his usual pace. He wrote that he needed a way to catch up.